A game studio's tooling vendor is finishing the setup that keeps clients' requests on Amazon Bedrock from being stored. A script is about to apply the strictest retention setting to every account in a list, and one of those accounts serves Claude Fable in production.

That account should come off the list. In the setup of zero data retention (ZDR) for end customers on Amazon Bedrock, the retention mode is normally set to `none`, which makes Amazon Bedrock block any model that would store requests or responses. The `none` mode can block Claude Fable, so running the script could cut off the vendor's production traffic to that model.

For any account or project that serves Claude Fable, the mode stays as it is and the developer contacts the Anthropic account team. For other models, the developer checks each model's allowed modes before setting `none`.